Anthropic's webinar "Maximizing Value from Claude Code" covers how to get the most out of prompt caching, which keeps a session's history cached so that it costs less than ordinary input. It names three changes that break the cache in Claude Code: switching the model, changing the effort level, and changing fast mode. The webinar teaches the right moments to make these changes so that the history stays cached.